**Designing a record for saved flagged messages**

When you store the flagged messages of a Safety Case, mirror what the Safety Cases API (beta) returns. Identity and location come as `item_id`, `organization_id`, `workspace_id`, and `user_profile_id`; timing as `created_at` and `content_expires_at`; the sender as `actor`. `read_reason` holds a value such as `{"type": "safeguards_review"}`, and `details` nests `type`, `message_id`, `model`, `content`, and `content_unavailable_reason`. Leave room for new `actor`, `read_reason`, and `content_unavailable_reason` types, which Anthropic can introduce. The object carrying all of this has the type `compliance_review_item`.